For a Claude Managed Agents (beta) session without custom tools and outside a self-hosted sandbox, a handler can approve all the calls that an idle event lists. Those two conditions are required for this pattern. Place the Python code below in the event loop of your tool confirmation handler, where `stop` is the event's `stop_reason`:

```python
for event_id in stop.event_ids:
    client.beta.sessions.events.send(
        session.id,
        events=[
            {
                "type": "user.tool_confirmation",
                "tool_use_id": event_id,
                "result": "allow",
            }
        ],
    )
```

Each listed ID becomes the `tool_use_id` of a `user.tool_confirmation` whose `result` is `allow`.